The tool call frame in Inference hooks, a Claude Enterprise feature, lists Claude's tool calls for an organization's AI security server to allow or deny. It is delivered to the same endpoint as the prompt frame, the request that carries the conversation before a model call. Headers, signature, and top-level fields are the same for both. Where `session_id` is set, the two frames have an identical value. The `request_id` is not shared: the tool call frame gets its own, and it is opaque.